**Q: We're all in one time zone, so plain local timestamps are fine in the Claude for Manufacturing maintenance export, and I can put 0 in the close date for open jobs, right?**

Neither is allowed. The maintenance export spec in Anthropic's Claude for Manufacturing plugin requires both `opened_at` and `closed_at` to be ISO 8601 timestamps that include an offset, like this:

```
2026-09-08T06:12:00-04:00
```

The stated reason is that naive timestamps, meaning those with no offset, break cross-system correlation. As for the close date, `closed_at` is required once a work order is closed. While the work order is still open, the field is left blank, never zero. `opened_at` is required on every row.